To control storage bills, an analytics startup's provisioning scripts attach a cleanup rule to every Amazon S3 bucket, expiring objects after a set time. The same script built the bucket for the startup's Claude workspace, and **Test setup** in the Claude Console's **Connect storage** dialog fails.

That bucket is customer-owned storage for Enterprise Frontier Safeguards (beta), holding the workspace's Sealed Safety Data. A bucket built with your own tooling must copy three things from the CloudFormation template in the dialog's **Create in AWS** step: the lifecycle rules, the S3 Inventory configurations, and the bucket policy. No other lifecycle rule should be added.

**Test setup** fails when one of the template's required lifecycle rules is missing, and also when another rule expires objects. The engineer removes the cleanup rule from this bucket, confirms that the template's rules are all present, and tests again.